Unblocked claims in its Claude marketplace listing that "One MCP server replaces a dozen." MCP, the Model Context Protocol, is one of the ways coding agents connect to Unblocked. On the server side, Unblocked says, context is ranked, compressed and assembled before it reaches the agent. The stated effect is that the agent reasons over higher-quality input.